**Hundreds of definitions crowding the context window**

Loading every tool definition into context is wasteful when a request about calendars has no use for the billing, shipping or analytics tools. A better arrangement lets Claude discover the handful of relevant tools by itself and leaves the rest unloaded. On the Claude API, that arrangement comes from a server-side tool called the tool search tool, intended for large libraries in which few entries matter to any given request.